A server-side Zoom bot may need to manage breakout rooms programmatically, send and receive in-meeting chat, or control local, cloud and raw recording. It may also need to run with no GUI in Docker or on a server, supported by pre-built Dockerfiles for CentOS/Ubuntu, PulseAudio virtual devices for audio, and a GLib event loop for async callback handling. The Zoom plugin's `meeting-sdk/linux` skill, in the anthropics/knowledge-work-plugins repository, counts all of these among the key features of the Zoom Meeting SDK for Linux.